Reconciling net income (loss) to net cash from operations calls for adjustments for depreciation and amortization, stock-based compensation, amortization of debt issuance costs, deferred income taxes, loss (gain) on disposal of assets, impairment charges and other non-cash items. Next come the changes in operating assets and liabilities: accounts receivable, inventory, prepaid expenses and other assets, accounts payable, accrued liabilities, deferred revenue and other liabilities. That sequence is how operating activities appear in the indirect-method cash flow reference format of `financial-statements`, a finance plugin skill in Anthropic's knowledge-work-plugins GitHub repository.